**Q: Suppose validation logic inside my middleware throws my own `DomainException`. Will it come out of the Anthropic PHP SDK as one of the SDK's API exception classes?**

No, your application catches the `DomainException` exactly as it was thrown. The Anthropic PHP SDK passes exceptions from middleware (code that runs around each HTTP request) through unchanged, with two exceptions to the rule:

- A PSR-18 `ClientExceptionInterface`, the exception type of the PSR-18 HTTP client standard, is treated as a connection error. It surfaces as `APIConnectionException`.
- An `Anthropic\Core\Exceptions\RetryableException` makes the SDK retry the attempt, and it is thrown unchanged when no retries remain.

Nothing else is converted. A catch block written only for the SDK's exception classes will therefore miss a custom exception thrown by your middleware.